Claude Mythos 5 can receive mid-conversation system messages through the Messages API on Claude Models on Google Cloud (Google managed) and on Microsoft Foundry (hosted on Anthropic). Such a message has `role: "system"` and sits inside `messages`, adding an instruction without a change to the top-level `system` field. Three platform lists for the feature leave Claude Mythos 5 out: Amazon Bedrock (bedrock-runtime), Claude Platform on AWS and Microsoft Foundry (hosted on Azure).